Get effective organization settings (`GET /v1/compliance/organizations/{org_uuid}/settings`, Anthropic's Compliance API) leaves out every setting that the organization's administrators cannot change. There are two reasons a setting can fall into that group: Anthropic policy controls it, or it is not available to that organization. As a result, the rows in the `settings` array vary from one organization to another. The correct reading of an absent row is "not controllable by this organization's administrators". It never means "off".